# Bundle credentials and Bundle Domains in Claude Tag, compared

Two endpoints in the Claude Tag beta organization API affect which hosts a session can reach through a Bundle, an object that is attached to Slack channels or workspaces. Create Bundle Credential adds a secret for certain hosts and paths. Create Bundle Domain adds a rule that allows or blocks requests.

| | Bundle credential | Bundle Domain |
|---|---|---|
| Created with | `POST /v1/organizations/claude_tag/bundles/{bundle_id}/credentials` | `POST /v1/organizations/claude_tag/bundles/{bundle_id}/domains` |
| Effect | Sessions using the Bundle can reach the credential's hosts and paths, and Claude Tag adds the credential to those requests. | Requests are allowed or blocked in the sessions that can use the Bundle. |
| HTTP methods | Any method is covered. | Allowing a named host covers only `GET`, `HEAD` and `OPTIONS` by default. |
| Repeat after a timeout or 5xx | The repeat returns 409 if the credential was stored. | The repeat returns 409 if the Bundle Domain was stored. |

The two differ most in their handling of methods. A credential opens every method to its hosts and paths, while allowing a named host as a Bundle Domain stops other methods that only the environment allowed. A block is not final either, since a Bundle attached closer to the channel can override it.

They share one exclusion. In an Anthropic-hosted environment, neither the credential nor the Bundle Domain applies to Claude's fetch tool, to API requests on GitHub or to Git operations on GitHub.

To check the domain rules after a change, a `GET` on the `/domains` path lists the hosts that the Bundle allows or blocks, with the newest by `created_at` first.